Checking whether a Slack channel or workspace stores a Claude Tag setting itself is possible by reading the per-setting origins when `include_inherited` is not used. A stored setting points back to that same channel or workspace, while an unstored one shows null, or an empty list in the case of `instructions`. The beta Claude Tag API object holding these origins, one for each value in `settings`, is `BetaClaudeTagSettingSources`.